**Seeing what blocks members and how much they use**

*Q: I'm a new organization owner in Claude for Government. Where can I see what's still stopping people from using Claude, and who is using how much?*

Two pages in your organization's admin view of the web portal cover this. Readiness, under Settings, lists what still blocks your members. It shows required steps as well as optional items, such as Assign seat tiers to members, which has an Open Users link.

Users, under People, lists every member of the organization. For each person you see the role (what they can manage), the seat tier (which models they can use and how much), their usage against the five-hour and seven-day limits, and their last login.